Planners at a city bus operator ask for ridership totals across every route. The tool behind that request tallies the entire network in one pass, with no cap on how long it may run, and on busy days Claude's script gives up before the numbers come back.

The assistant runs `claude-opus-5-6` with programmatic tool calling, so Claude's code calls the tool from a code execution container (`code_execution_20260120` or later). A pending call there waits about 4 minutes for its result, then raises a `TimeoutError` in the code.

Two changes on the developer's side prevent this. First, implement a timeout around the tool's own execution, so the backend stops and answers before the window closes; an error message can go back as the `tool_result` content. Second, consider breaking the long job into smaller chunks, such as a tool that takes one route, which Claude's code can call in a loop.